A research coordinator at a museum keeps a hand-typed spreadsheet of which scans and catalogs curators add to shared Claude projects, and it is always behind. Tomasz, the museum's developer, offers to generate the list automatically.

He can read it from the Claude Compliance API activity feed, `GET /v1/compliance/activities`, where `claude_project_file_uploaded` records that a file was uploaded to a Claude project.

```
GET /v1/compliance/activities?activity_types[]=claude_project_file_uploaded
```

Every such activity carries `claude_file_id` for the file and `claude_project_id` for the project that received it. Three further fields are optional and nullable: `filename`, `purview_sensitivity_labels` (Microsoft Purview sensitivity labels, given as Found, NotApplicable, Unreadable or NotChecked) and `inference_hooks_not_checked_reason`. Because `filename` may be missing, his script falls back to `claude_file_id` for the row label. He keeps paging until `has_more` is `false`, since a page can hold fewer than `limit` activities while more remain.